Farida administers a fleet of Linux build machines. A developer hands her a Python agent that lets Claude run shell commands and assures her that the commands are isolated out of the box. She wants to confirm that before rolling it out.

In the Python Agent SDK, isolation is opt-in. The `enabled` key of `SandboxSettings` turns on sandbox mode for command execution, and it defaults to `False`. The developer has to set it:

```python
from claude_agent_sdk import ClaudeAgentOptions

options = ClaudeAgentOptions(sandbox={"enabled": True})
```

Farida has work to do as well. The sandbox depends on platform support, and on Linux it also needs tools like `bubblewrap` and `socat`, so her machines must have them. If an enabled sandbox fails its startup check, the Python SDK by default runs commands unsandboxed with a warning on stderr. Adding `"failIfUnavailable": True` makes it stop instead.